Where does spending come from when a TypeScript app works with uploaded files on the Claude API? It comes from messages: content referenced by `file_id` is billed as input tokens. Housekeeping adds nothing, because the Files API's upload, `client.files.list()` and `client.files.delete()` are free. The Files API needs SDK 0.119.0 or later, no beta header, and a platform other than Amazon Bedrock or Google Vertex AI.

```typescript
import Anthropic from "@anthropic-ai/sdk";

const client = new Anthropic();
// The file's content is billed here as input tokens
await client.messages.create({
  model: "claude-opus-5-6",
  max_tokens: 16000,
  messages: [
    {
      role: "user",
      content: [
        { type: "text", text: "Summarize the key findings in this report." },
        {
          type: "document",
          source: { type: "file", file_id: "file_011CNha8iCJcU1wXNR6q4V8w" },
        },
      ],
    },
  ],
});
```